A portfolio manager who just received access to Claude's six specialized finance tools is searching for a command to launch the valuation one. She doesn't need a command. Claude for Financial Services Skills work automatically when they are relevant, and Claude determines from the request which Skill is needed. Typing "Create a DCF model for Company XYZ" makes Claude use the Discounted Cash Flow (DCF) modeling Skill, and asking for "comps analysis for ABC Corp" triggers the comps analysis Skill.

When she wants a guarantee that Claude uses a particular Skill, she can name it in the prompt:

```
Create a DCF model for Company XYZ, please use DCF skill
```

These Skills are in research preview for Claude for Financial Services users granted access from the waitlist, and "Create and edit files" must be enabled to use them.